Omar is a people analytics specialist preparing a quarterly hiring report. He wants the demographic figures stored in Greenhouse and the details behind rejected applications, and he would rather ask for them than dig through the system.

The official Greenhouse MCP server has a reporting and compliance area for requests like this. Its Claude marketplace listing says Claude can pull EEOC and demographic data, AI opt-out statuses and rejection details for reporting. Because the server connects Claude to the entire Greenhouse recruiting workspace and takes plain-language requests, Omar can ask Claude to pull the demographic data and rejection details for his report. EEOC data and AI opt-out statuses are available through the same connector.